The HubSpot integration for Claude supports three sales tasks, according to its Claude marketplace listing: forecasting pipeline, qualifying leads and updating deal stages. The listing's wording is "Forecast pipeline, qualify leads, and update deal stages in seconds." The speed claim of "in seconds" is the listing's own description of the integration, which brings HubSpot customer context into Claude.